**Stopping add-ons from calling a model on their own**

Priya leads a small team that has installed several add-ons to Claude Code. She wants one place to refuse certain add-on calls or answer them with a canned result, and she has been patching each add-on by hand.

A Claude Code mod can do this from a hook. A mod is a plugin whose entry module exports `register(on, options)`. Most mods API methods are also events, named for their namespace and method, such as `fs.read`, `model.complete`, or `ui.open`, so Priya can hook `model.complete`.

She first checks that the event appears in the `OpEventOf` type in the type declarations for her build. For a listed event, the hook can return any of three results:

```js
return next(e)          // pass the event on
return { deny: reason } // refuse it
return { value }        // answer it
```

Before refusing, she reads `next.origin`, because other callers fire these events too.